The Claude Code usage tab is one of two Claude Code tabs inside the Claude Enterprise admin console; the other is focused on value. Anthropic announced both on July 2, 2026. The usage tab shows active developers, session counts and top commands across the organization, and its data is updated daily.